Splice has a listing on the Claude marketplace, at claude.com/marketplace/plugins/splice, with an "Add to Claude" button. Once added, Splice lets a person working in Claude search Splice's catalog of sounds and build stacks, meaning sets of complementary sounds. The listing's tagline sums this up as "Search Splice's sounds catalog, build stacks & more!"